**Q: If I bookmark exactly one page about prompting Claude, which should it be? I keep a short list of links for my team and I want the one Anthropic itself treats as the main reference.**

Bookmark "Prompting best practices":

https://platform.claude.com/docs/en/build-with-claude/prompt-engineering/claude-prompting-best-practices

Anthropic calls it the living reference and tells developers to start there. It serves two purposes. First, it covers all the prompting techniques, from clarity and examples to XML structuring, role prompting, thinking, and prompt chaining. Second, it is the starting point for model-specific tuning guidance for Claude's latest models.

The page also wins in a disagreement with Anthropic's GitHub prompting tutorial: that tutorial was written for Claude 3 models, and the best practices page is the one to follow where the two differ.